**We have a dozen incident channels with similar names. As far as I understood, a Claude Tag bundle belongs to a single channel, so do I need a dozen copies?**

You don't need copies. A bundle, which is Claude Tag's named set of connectors, repositories, allowed domains, plugins, and instructions for one kind of work, can apply in many places at once. You can build one bundle and add each incident channel to it, or apply it to a workspace or all of Slack.

Because your channels have similar names, there is a further option: an Owner can apply a bundle to every channel whose name matches a pattern. If you aren't an Owner, ask one to set up the pattern.